An engineering director has ten minutes to read a write-up on which conveyor drive to adopt, and she wants to know in advance what it will cover.

When the write-up comes from the trade-study-report skill in the Claude for Manufacturing plugin, it is the decision memo that Claude writes in Step 6. A trade study is a weighted comparison of design options, and the memo is the document that defends the pick in review. It contains five things: the recommendation, the reasoning behind it, the sensitivity finding (how the result responds when criterion weights are varied), the options that were ruled out and why, and the residual risks that remain in the recommended option. The skill directs Claude to `reference/decision-memo.md` for this step.